**`CLAUDE_CODE_HORIZONTAL_SCROLL` and fullscreen additions in 2.1.354**

`CLAUDE_CODE_HORIZONTAL_SCROLL`, set to `0`, makes Claude Code wrap wide tables and code blocks instead of scrolling them.

```
CLAUDE_CODE_HORIZONTAL_SCROLL=0
```

The variable came with version 2.1.354 (December 21, 2026), which added horizontal scrolling with the mouse for that content in fullscreen, except on third-party providers. The same release added image thumbnails to the fullscreen transcript in iTerm2 3.7.9 and later, except in tmux and on third-party providers.